Bedrock-only companies may have nowhere to put user profiles when they start offering zero data retention (ZDR) to customers on Amazon Bedrock, because they might lack an Anthropic organization. Before access is requested, their admin signs up for free in the Verification Portal (https://portal.anthropic.com) as **Company or organization**, and profile creation follows afterward in that new organization. Companies whose profiles already exist should check the location. One location calls for asking the Anthropic account team how to get ZDR: Claude Platform on AWS.